A sales dashboard has a download button for a report held on Claude Platform. The developer wired it to `GET /v1/files/{file_id}`, and users receive details about the report instead of the report.

The Claude Files API separates a file's description from its content. The path in use is GetFile, which returns file metadata. Its SDK method name makes that plain: `retrieve_metadata`. The content comes from a different operation, DownloadFile, whose path adds `/content`:

```
GET /v1/files/{file_id}           # GetFile: metadata
GET /v1/files/{file_id}/content   # DownloadFile: file content
```

Pointing the button at the second path fixes the dashboard, and the first remains useful wherever only information about the file is wanted. Neither call needs a beta header, because the Files API is out of beta.